An employee who opens a document with a blocked Microsoft Purview label by mistake sees a message in the Claude task pane, and Claude does not read the document. An employee who sets out to get around the restriction is not stopped. Guarding against accidents, not deliberate workarounds, is the purpose of sensitivity label blocking in Claude for Excel, PowerPoint, Word, and Outlook. Organizations on Enterprise plans can enable it for members who sign in with a Claude organization account, alongside their own access controls.